Embeddings provider selection for a Claude Platform project can rest on three factors. The first is training data: how large the model's dataset is and how relevant it is to the domain being embedded. The second is inference performance, which covers embedding lookup speed and end-to-end latency and matters particularly for large-scale production deployments. The third is customization, such as continued training on private data or specializing a model for a very specific domain. The comparison is between third parties, as Anthropic has no embedding model.